A summary response in the Claude Cookbook's traditional compaction example may contain `<think>` blocks, which session memory does not need. The example deletes them and adjusts its token figure: it divides the length of the deleted text in characters by 4 and subtracts that from `response.usage.output_tokens`, which gives only a rough size for the summary. In the Python recipe "Session memory compaction", the deleted text, `removed_text`, is the second value returned by the helper `remove_thinking_blocks()`.

```python
approximate_summary_tokens = response.usage.output_tokens - round(
    len(removed_text) / 4
)  # rough estimate of tokens removed from summary
```